`delete_session_via_store()` is the Claude Agent SDK for Python call that triggers the S3 reference adapter's `delete()` method, which removes all part files for a session. `delete()` is called only when you invoke that function; the adapter never deletes objects on its own. To expire transcripts, configure an S3 lifecycle policy on the bucket/prefix. Transcripts on local disk under `CLAUDE_CONFIG_DIR` are handled separately: the CLI's `cleanupPeriodDays` setting sweeps them independently.